An agent that drafts seating charts for wedding planners put two feuding relatives at one table, and its developer is about to write a script that replays the run step by step. With Claude Managed Agents, no script is needed. The product is in beta on the Claude API and Claude Platform on AWS, and it offers three separate views of a session.

To see what the agent did, open the session viewer in the Claude Console. It takes no code, but only Developers and Admins can access it. To see what the work consumed, read the `usage` totals on the session, a property spelled `Usage` in the C# and Go SDKs. To get the session's turns, model requests, and tool uses into the observability platform the team already runs, set up OpenTelemetry tracing.